`deniedModels` and `availableModelsMatch` are Claude apps gateway policy keys that block specific models or versions the `availableModels` allowlist would otherwise permit. A request for a blocked model gets a `400` at `/v1/messages`, and the model is omitted from `/v1/models`. Enforcement happens in two places with separate requirements: the gateway's check needs Claude Code v2.1.299 or later on the gateway server, and the CLI's check needs v2.1.283 or later on clients. Earlier clients ignore both keys.